How does a custom handler learn which session it was called for in self-hosted Claude Managed Agents (beta)? The session ID arrives in `ANTHROPIC_SESSION_ID` and the work item ID in `ANTHROPIC_WORK_ID`. The environment's ID and key come through as `ANTHROPIC_ENVIRONMENT_ID` and `ANTHROPIC_ENVIRONMENT_KEY`. For the work item itself, the handler reads JSON from standard input. All of this is delivered by the `ant` CLI poller to whatever script you register with the `--on-work` flag of `ant beta:worker poll`.